A developer adds a plugin marketplace that a contractor sent him, and Claude Code turns it down with wording that doesn't quote the marketplace's own name:

```text
This marketplace's name is another spelling of "<reserved>", a reserved marketplace name. It is not exactly the reserved name it appears to be.
```

In his terminal, `<reserved>` is filled in with the reserved name concerned. This is the refusal Claude Code gives at add time when a marketplace's name is another spelling of a reserved name and that name would need shell quoting. Other such names get a refusal that quotes them, as in `Failed to add marketplace: "claude.code.plugins" is another spelling of "claude-code-plugins", a reserved marketplace name.`

The remedy is the same for both wordings. The marketplace needs a name that doesn't spell a reserved one, and then he adds it again.